**The `source: 'archive'` plugin config variant**

`source: 'archive'` is a plugin config variant in the `Settings` of the Claude Agent SDK for TypeScript, added in version 0.3.224. It installs a plugin from a zip file over HTTPS. The variant takes a `url` and an optional `sha256`. With a placeholder address and hash, it looks like this:

```ts
{
  source: 'archive',
  url: 'https://example.com/plugin.zip',
  sha256: '<sha256 value>', // optional
}
```